# Decision guide: which Claude Tag control should stop organization-billed DMs?

In Claude Tag, a Slack member without a connected Claude account can DM Claude for a limited time at the organization's expense. Three controls end that. All three apply to members who have already started, and each has a side effect, so choose by what you can afford to lose.

**Choose the restriction toggle if members without accounts shouldn't use Claude anywhere.** Turn it on under **Access** on the **Advanced** tab of **Claude's access > Channels > Slack**. It is labeled **Restrict to your organization** on the Team plan and **Restrict to roles with Claude Tag access** on Enterprise. The side effect is that members without a Claude account in your organization lose Claude in channels too. On Team, the toggle doesn't always require sign-in in Slack Connect channels. Only an Owner can change it.

**Choose Allow direct messages if Claude should work in channels only.** At `claude.ai/admin-settings/claude-tag`, select **Edit** on the **Direct messages** row and turn the toggle off. Members who have connected a Claude account then can't DM Claude either, and group DMs stop as well. This also takes an Owner.

**Choose the workspace switch if channel responses can stop.** At the top of the **General** tab of the workspace's page, turn off **Enable Claude Tag in this workspace**. For a workspace that follows the **Slack** page, turn off **Respond in all channels** (or **Respond in channels**) on that page. Claude stops responding in every channel that follows the switch, while one-to-one DMs from members with a connected account keep working.

| To keep | Avoid |
| :- | :- |
| Channel use by members without accounts | Restriction toggle, workspace switch |
| DMs for members with connected accounts | Turning off **Allow direct messages** |
| Channel responses in general | Workspace switch |